**claude-for-msft-365-install**

The `claude-for-msft-365-install` plugin, titled "Claude for Office — Direct Cloud Setup", lives in Anthropic's GitHub repository `anthropics/financial-services`. It is admin tooling for the Claude Office add-in. Its job is to configure that add-in so that it calls an organization's own cloud instead of Anthropic's API. The three supported targets are Vertex AI, Bedrock, and an LLM gateway.